`claude_skill_enabled` and `claude_skill_disabled` are Claude Compliance API activity types that record a user enabling or disabling a skill for their own account. Both appear in the `GET /v1/compliance/activities` feed, as `ClaudeSkillEnabled` and `ClaudeSkillDisabled` objects. They identify the skill through the optional, nullable `skill_id` and `skill_name`, and they have no `scope`, `owner_user_id` or `skill_version` field. For a skill that works as a plugin, `claude_plugin_enabled` or `claude_plugin_disabled` is recorded instead.